A managed-services technician named Kofi pushed a hand-edited configuration to a client's test laptop. The first sign-in attempt stopped with `AADSTS50194`, an error about multi-tenant being required, and he started to think the app registration had to be rebuilt.

In the setup of the remote Microsoft 365 connector for Claude Desktop on 3P, `AADSTS50194` means that the Tenant ID is missing from the configuration. The fix is to add it. The `m365` entry in `managedMcpServers` carries the value as `tenantId` inside `oauth`:

```json
"oauth": {
  "clientId": "APPLICATION_CLIENT_ID_FROM_STEP_2",
  "tenantId": "DIRECTORY_TENANT_ID",
  "scope": "api://07c030f6-5743-41b7-ba00-0a6e85f37c17/access_as_user offline_access"
}
```

Kofi copies the Directory (tenant) ID shown in **Entra admin center → Overview** and puts it in place of `DIRECTORY_TENANT_ID`. The `clientId` placeholder stands for the client ID of the app registration in the client's own Microsoft Entra tenant. He then deploys the corrected configuration.